Getting a series of Server-Sent Events (SSE) back from the Claude Messages API depends on one boolean in the request body. Comparing Anthropic's two cURL samples for `claude-opus-5-6` shows it: the ordinary request has `"max_tokens": 16000` and no such flag, while the streamed one raises the figure to `"max_tokens": 64000` and adds the flag. That flag is `stream`, set to `true`:

```bash
curl https://api.anthropic.com/v1/messages \
  -H "Content-Type: application/json" \
  -H "x-api-key: $ANTHROPIC_API_KEY" \
  -H "anthropic-version: 2026-10-21" \
  -d '{"model":"claude-opus-5-6","max_tokens":64000,"stream":true,"messages":[{"role":"user","content":"Write a haiku"}]}'
```